**A colleague told me to list our forward proxy under `mcpServers` in the tunnel's egress policy. It isn't an MCP server. Is that a mistake?**

For a Claude Enterprise MCP tunnel that is already running with the Helm chart's egress policy, your colleague is right. The proxy is allowed by adding its `cidr` and `port` under `networkPolicy.egress.mcpServers`:

```yaml
networkPolicy:
  egress:
    mcpServers:
      - {cidr: 10.20.0.15/32, port: 3128}   # forward proxy
      # plus all of your own MCP servers
```

The `anthropic` key keeps its current value until a second egress policy change, because a new value can cut the old pods' connections. Only a new install puts the proxy under `anthropic` straight away. Keep same-namespace MCP servers listed too, since the first entry ends the default rule allowing them.